What began as a simple question-and-answer feature in a genealogy research product has grown. It now processes record collections in bulk, keeps long-running conversations, condenses them as they lengthen, and hands some jobs to an agent. The check for declined requests was written for the original single call only.

Refusals on Claude Platform can appear in batches, threads, compaction and Managed Agents, and how a refusal shows is documented for each of these four. The Refusal responses reference covers them alongside the fields of a refusal and when it arrives. The developer maps each part of the genealogy product to the feature that it uses, looks up how a refusal shows there, and verifies the detection code against each case instead of trusting that the single-call check covers them all.